**Client-written summaries and plain cuts (preserved thinking)**

A client-written summary is one your own code produces to replace older turns; a plain cut deletes those turns with nothing in their place. Both change the history ahead of the turns you keep. On Claude models with preserved thinking, such as Claude Opus 5.5, either approach requires one of two actions on the Claude API: strip the thinking from the kept turns, or send `"drop_block"`. Every further cut invalidates the kept turns' thinking once more, so cut seldom and take a large step each time.